**Q: Our team is split between VS Code and PyCharm. Does Claude Code work inside both, and do we get the same things?**

Both editors are covered, each by its own Claude Code extension, and their feature lists differ a little.

In VS Code, the extension is meant for staying in the editor without switching over to a terminal. It gives you inline diffs, an integrated terminal, and file context.

PyCharm users install the Claude Code extension for JetBrains, which also serves IntelliJ, WebStorm, and the other JetBrains IDEs. It provides a diff viewer, selection sharing, and a terminal session.

Either way, the engine underneath is the same one that the Claude Code CLI uses, though the IDE extensions lack some CLI-only features such as scripting and the Agent SDK.